Noor is writing an onboarding guide for an agency whose developers reach Amazon Bedrock from Claude Code in five different ways. She wants one accurate paragraph on which of them get their sign-in details held in memory between requests.

Claude Code's credential cache stores whatever the AWS default credential provider chain resolves. Four of the five methods are covered:

* profiles saved with `aws configure`
* access keys exported as environment variables
* SSO profiles selected with `AWS_PROFILE`
* AWS Management Console credentials from `aws login`

The exception is the Amazon Bedrock API key, the bearer token set in `AWS_BEARER_TOKEN_BEDROCK`. It doesn't use the provider chain, so the cache plays no part. For the four covered methods, Noor notes that credentials are reused until five minutes before expiry, or for one hour when no expiration is present.